**Starting Claude Code with `--bare` stops installed mods**

Launching Claude Code with `--bare` puts it in a mode where an installed plugin that isn't managed doesn't get its hooks module loaded, so nothing its mod adds appears. The debug log confirms this cause. After the mod's name and `not loaded:`, the reason reads `installed plugins that are not managed load no hooks module in this mode (--bare)`. Seeing that text points to the launch flag.